**Client-side safety checks end on February 16, 2027**

Client-side safety checks will stop working on February 16, 2027, and server-side safety checks will become a requirement from that day. The feature affected is auto mode in Anthropic's Claude products. Keeping access depends on preparing in advance: users have to bring their Claude products up to date and check whatever gateway they use before the cutoff. Anthropic announced the change on December 18, 2026, in a changelog entry marked Deprecated and titled "Auto mode changes on February 16, 2027".